**Reviewing a CMEK key policy for Claude Platform on AWS before it ships. Which principals get which KMS actions in the standard sample?**

The sample AWS KMS key policy for customer-managed encryption keys (CMEK) uses `"Version": "2012-10-17"` and contains three `Allow` statements:

| Sid | Principal | Actions |
| --- | --- | --- |
| `AccountRootAdmin` | `arn:aws:iam::<AWS_ACCOUNT_ID>:root` | `kms:*` |
| `AllowClaudePlatformOnAWSCrypto` | `aws-external-anthropic.amazonaws.com` | `kms:Encrypt`, `kms:Decrypt`, `kms:GenerateDataKey` |
| `AllowClaudePlatformOnAWSDescribe` | `aws-external-anthropic.amazonaws.com` | `kms:DescribeKey` |

Only your account's root principal receives `kms:*`, while the service principal receives four specific actions across two statements. In your review, confirm that every `<AWS_ACCOUNT_ID>` was replaced with the ID of the AWS account that hosts the organization. Also confirm that both service principal statements still carry an `aws:SourceArn` condition, which must not be removed from either.